`external_id` is a local value in the Terraform file for a Claude Enterprise Frontier Safeguards (EFS) S3 bucket. It is `anthropic-efs:<organization_id>`, or `anthropic-efs:<organization_id>:<user_profile_id>` for one customer's bucket. Hashed with the bucket name, it yields the 20 characters in the role names:

```hcl
role_digest = substr(sha256("${local.external_id}/${var.bucket_name}"), 0, 20)
```

A reapply with a different value for either ID stops and says why. Forcing it replaces the IAM roles, and once "Test setup" has passed, Anthropic can then no longer reach the bucket.